`decider: "person"` is a value that a Claude Code mod can include in its answer to `tool.check`, an event about a tool call that a mod's hooks respond to. Claude Code 2.1.304 (October 19, 2026) added it.

```
decider: "person"
```

With this value in the answer, only the permission dialog or a host's callback can approve the ask. Where nobody can be asked, the ask is refused, and the refusal carries the reason that the mod gave.